**Q: Just got my first printer. How do I get a Claude 3D Builds design onto it?**

In Claude 3D Builds, which is in beta on Pro, Max, and Ultra plans, follow these steps:

1. Open the design's Build it view. If the print bed isn't visible, click "Parts" and then "View bed."
2. Select your printer.
3. Click "Download 3MF."
4. Open the downloaded file in your printer's slicer, which is the software that prepares a model for printing.
5. Review the settings there, and enable supports if the design needs them.

The last two steps happen in the slicer, outside Claude, so have that software ready.